Skills, the folders of instructions, scripts, and resources that Claude loads for specialized tasks, are available to users on six plans: Free, Pro, Max, Ultra, Team, and Enterprise. One condition applies on every one of those plans: code execution must be enabled, because the skills feature requires it.